**What's the right way to check for drift between my config file and the stored agent in Claude Managed Agents? The version I read back has more in it than I wrote.**

The extra content is normal. A read of the agent can hold fields and defaults that you never sent, so a full equality check can report a difference when nothing of yours changed. Compare only the fields that you set, and update the agent only when one of those differs.

Take care when an update is needed. Updates replace `tools`, and a custom tool sent without its `permission_policy` silently resets to `always_allow`, the default. Keep each tool's policy in your config file so that it goes out with the update.